**What else can the Go batch service do?**

*So far I've only used `New`, `Get` and `ResultsStreaming` for Claude Message Batches in Go. Is that the whole service, or can I also abort a job and see which jobs exist?*

You can do both from the same `client.Messages.Batches` service in the Claude Go SDK. `Cancel` takes one batch ID and cancels that message batch. `ListAutoPaging` returns an iterator over your existing batches.

```go
canceled, err := client.Messages.Batches.Cancel(ctx, batch.ID, anthropic.MessageBatchCancelParams{})

iter := client.Messages.Batches.ListAutoPaging(ctx, anthropic.MessageBatchListParams{Limit: anthropic.Int(20)})
```

Check `err` after the cancel call. For the listing, loop with `iter.Next()`, read each batch with `iter.Current()`, and check `iter.Err()` when the loop ends.